**Inspecting what Claude answered for each test case**

After a prompt evaluation run, each answer from Claude can be read next to the input that produced it and the score it received. The Python pipeline in Claude Academy's course "Building with the Claude API" supports this by returning an array, stored in `results`, that contains one object for every test case. Claude's full response is under `output`, the original input is under `test_case`, and the evaluation score, a hardcoded value until a grader exists, is under `score`. This line displays them all:

```python
print(json.dumps(results, indent=2))
```